`fdis_...` marks the ID of a federation issuer, the Workload Identity Federation (WIF) resource on Claude Platform that registers an OIDC identity provider with an organization. Each issuer has a `jwks` field that controls how Anthropic fetches the provider's signing keys. The field is a discriminated union: its `type` value (`discovery`, `explicit_url` or `inline`) selects which shape the object takes. Issuers can be created and managed through the Admin API with an `org:admin` OAuth token.